**Pairing session: two developers and an empty thinking block**

Mira and Tomas are debugging what their code sends to the Claude Messages API during a tool loop, the exchange in which Claude calls a tool and the code returns the result in a second request.

**Tomas:** Why are we staring at JSON?

**Mira:** Reading the bodies is the right move in two cases: when you call the API with no SDK, and when you need to debug what your own code sends. We are in the second case. I have Anthropic's weather example for `claude-opus-5-6` open for comparison.

**Tomas:** Its requests look short.

**Mira:** Four top-level keys: `model`, `max_tokens`, `tools` and `messages`. Nothing else is there, and the first response still opens with this block, ahead of the `tool_use` block that holds the tool call:

```json
{ "type": "thinking", "thinking": "", "signature": "EosnCkYICxIMMb3L" }
```

**Tomas:** Our cleanup step deletes blocks with empty text, so that one disappears.

**Mira:** That is the bug. The text is `""`, but the block also has a `signature`, and it is required during tool use. It returns in the `assistant` message of the second request, alongside the `tool_use` block.

**Tomas:** The cleanup step also flattens `content` into a string.

**Mira:** It shouldn't. The example uses both shapes. The user's question, "What should I pack for Lands End today?", is a plain string. The other messages hold arrays of typed blocks: `thinking` and `tool_use` in Claude's first turn, `tool_result` in the `user` message after it, and `text` in the final answer.

**Tomas:** So Claude's first turn goes back as the array we received.

**Mira:** Yes, with both blocks in it.